Subtracting 1440 from the number after the space in `"1616173619.000000000 1500"` gives 60, a timezone offset in minutes equal to `+0100`. That is how the Snowflake SQL API v2 encodes `timestamp_tz`: seconds since epoch to 9 decimal places, then the encoded offset. The seconds format alone serves `timestamp_ltz` and `timestamp_ntz`, and also `time`, which counts from midnight. Whole days since epoch, sent as a string, represent `date`. These rules appear in the snowflake-api skill's reference in Anthropic's claude-tag-plugins repository.